A logistics company's platform engineer keeps infrastructure inventory in a nightly job. For the company's Claude Console (Claude Platform) organization, the job records workspaces, API keys and rate limits. When the company adopts Claude Enterprise (claude.ai) for its dispatch staff, she plans to point the same job at the new organization and to cover network address restrictions as well.

Only part of that plan carries over. The Admin API endpoints for workspaces, API keys and rate limits are available to Claude Console organizations and are not available to Claude Enterprise organizations. Those steps should run only against the Console organization.

The address restrictions are handled by the IP allowlist endpoints, which both organization types can use, in beta for each. That step can run twice, once with the Console organization's Admin API key and once with the Enterprise one, since the two types use different keys.